An onboarding bot for a developer-tools company should open a documentation site and explain the first steps to new users. Its author, used to defining custom tools, is unsure what name to give the capability to work with webpages.

No name is needed. To enable the browser use tool on Claude Platform, add one entry of type `browser_toolset_20260801`, with no `name`, to the `tools` array of a Messages API request. With the Python SDK and `claude-opus-5-6`:

```python
client = anthropic.Anthropic()

response = client.messages.create(
    model="claude-opus-5-6",
    max_tokens=2048,
    tools=[{"type": "browser_toolset_20260801"}],
    messages=[
        {
            "role": "user",
            "content": "Open example.com/docs and tell me how to get started.",
        }
    ],
)
print(response)
```

That entry supplies 27 member tools by default, such as `navigate` and `read_page`. The bot's own code runs the browser and carries out the calls that come back.